**Resending the original body isn't enough after server tools**

A plain resend of a refused Claude request doesn't redeem its token if server tools executed before the refusal. The retry has to pick up from the partial response by appending the assistant content that the refusal returned, which works only when no output format or forced tool was set. The fallback credit beta (`fallback-credit-2026-07-01`) signals the requirement with the 400 error `fallback_credit_token: this token must be redeemed by continuing the partial response (append the assistant content from the refusal)`.